A surfboard manufacturer's developer has stopped everything that connected Claude to the factory's order queue. She now writes a checklist for the company's Primary Owner and has only one line so far: archive it.

The checklist needs another line above that one, because archiving an MCP tunnel in Claude Enterprise doesn't revoke its tokens. An Owner or Primary Owner opens the tunnel's page from **Organization settings > Tunnels** (https://claude.ai/admin-settings/tunnels) in claude.ai and works in this order:

1. Under **Connect tokens** and **Setup tokens**, open each token's three-dot menu and select **Revoke**.
2. In the three-dot menu at the top of the page, select **Archive**.

She adds a warning to the checklist as well. Archiving is permanent, and it disconnects the tunnel's clusters and hosts. Deleting the stored credentials on every install follows as the final step.